**Q: Am I right that the handoff folders in the Claude for Law School Clinics plugin put the year first, so the fall 2026 one would be `2026-fall`?**

Yes, that is the convention. The legal-clinic plugin in Anthropic's claude-for-legal repository keeps its end-of-semester case handoff memos in a `handoffs/` directory with one folder per semester, and each folder name follows the pattern `[year]-[spring|summer|fall]`. The year leads, a hyphen follows, and the term is one of three values: spring, summer or fall. For 2026, the pattern gives these names:

```
2026-spring
2026-summer
2026-fall
```